## Writing your own file check for browser uploads

When the shipped `BetaNodeFilePolicy` does not fit, the Anthropic TypeScript SDK's beta browser toolset (`browser_toolset_20260801`) accepts a file policy of your own through its `filePolicy` option. The path check does not have to be written from scratch, since the module that exports the shipped policy also exports a helper for it. Base the custom policy on `betaCheckUploadPath(path, roots)` and make it implement `BetaFilePolicy`.

```ts
import {
  BetaNodeFilePolicy,
  betaCheckUploadPath,
} from '@anthropic-ai/sdk/helpers/beta/toolsets/node';
```